**Security review question: could an agent read my Git access token out of its sandbox?** We're evaluating self-hosted Claude Managed Agents, and I assume the token has to sit next to the clone for pushes to work.

That assumption doesn't hold here. A session can begin with your Git repository already cloned in its sandbox, which lets the agent read the code and push changes. The Git traffic passes through your self-hosted Claude Managed Agents server, which relays it and attaches your access token in transit. The token therefore never enters the sandbox. A second boundary is worth noting in your review: sessions can use only the Git hosts that you have allowed.